`/claude-api latency-optimize` takes two steps, in order, for a developer who has settled the model and effort level and now wants to work on prompt wording. Step one is an answer about that developer's own Claude API code, drawn from the Output tokens lever (a lever is a kind of change that can affect the wait): where wording can shorten the wait and where it can't. Only then comes step two, a single offer of `/claude-api hillclimb` with the goal "Cut latency", which needs a runnable eval.